**A string comes back, and the script has to interpret it**

In programmatic tool calling on the Claude API, a tool function returns a string to the script running in code execution. For `claude-opus-5-6` to write Python like `rows = json.loads(await query_database({'sql': '<sql>'}))`, sort the rows by revenue and print just the top five, it helps to know the format beforehand. Saying that the output is JSON prompts an attempt to parse it in code, and fuller schema detail leads to better processing. That information belongs in the tool's `description`:

```json
"description": "Execute a SQL query against the sales database. Returns a list of rows as JSON objects."
```